**Byte-stable prefix (Claude API prompt caching)**

A byte-stable prefix is static prompt content that is identical on every call, which Claude API prompt caching needs in order to hit. Volatile content goes below the breakpoint, the marker that ends the cached prefix. This Python SDK request freezes the system prompt with an explicit `cache_control` marker and carries the timestamp in the user turn:

```python
client.messages.create(
    model=MODEL,
    max_tokens=512,
    system=[{"type": "text", "text": SYSTEM_PROMPT, "cache_control": {"type": "ephemeral"}}],
    messages=[
        {"role": "user", "content": f"[session_started={datetime.now().isoformat()}]\n{question}"}
    ],
)
```

The model receives the same information, and the static content is no longer reprocessed at full price each time.